**Got a `tool_use` block named `wait` with an empty-looking input. Is that malformed? Earlier ones had `timeout_seconds`.**

It's valid, because `timeout_seconds` is optional. The wait tool, which lets Claude wait for results of async tool calls on the Claude API, is called the same way as any tool your application runs: `stop_reason` is `tool_use`, and the response holds a block like this:

```json
{ "type": "tool_use", "id": "toolu_02", "name": "wait", "input": { "timeout_seconds": 120 } }
```

When the field is present, Claude has set it to cap that single wait. The API takes no action on the value, so in this example nothing happens server-side at 120 seconds. Your application applies the limit and answers the call.